**Q: I was told that customer-managed keys and zero data retention never mix at Anthropic. We're on Claude Enterprise with Claude Code ZDR, so are keys off the table for us?**

That rule is narrower than you were told. On Claude Enterprise, an organization can use customer-managed encryption keys (CMEK) and Claude Code ZDR (zero data retention) together. The conflict you heard about belongs to Claude Platform, where CMEK and legacy zero data retention (Legacy ZDR) can't share a workspace. Check which product and which kind of ZDR a statement refers to: Claude Enterprise with Claude Code ZDR allows the pairing with CMEK, while a Claude Platform workspace on Legacy ZDR does not.